# How to move a project from version 0.6.0 to 0.14.0 of the Anthropic TypeScript SDK

This procedure walks through the releases of the Anthropic TypeScript SDK (anthropic-sdk-typescript) between August 2023 and February 2024, two of which were marked as breaking.

1. **Set a default timeout.** Version 0.6.1 (2023-08-23) allowed clients to have one, and it exported the `RequestOptions` type for use in your own code. Do not expect the `X-Stainless-Timeout` header in this range, because the client began sending it only in version 0.37.0 (2025-02-24).

2. **Revisit error handling.** In version 0.6.5 (2023-10-11), error messages gained the status code and the package exported a root error type. That release also supported importing node or web shims manually.

3. **Choose an install route.** Installing the package directly from GitHub became possible in version 0.10.0 (2023-11-21).

4. **Adopt messages.** The messages endpoint, with streaming helpers, was added in version 0.11.0 (2023-12-19). The same release let the client read its base URL from an environment variable.

5. **Fix the first breaking change.** Version 0.12.0 (2023-12-21) removed the `anthropic-beta` and `x-api-key` headers from the param types. Search the project for both names and check each place where they are passed as params.

6. **Account for the second breaking change.** Version 0.14.0 (2024-02-13) made messages generally available, and the release flagged that step as breaking. Review any messages code written against versions 0.11.0 to 0.13.0 before finishing the upgrade.